# Worked example: browsing and using plugins on a Claude Pro plan

Dana works in marketing and uses Claude on the web with a Pro plan, which already has the unified Plugins page for plugins, skills, and connectors. She wants to review what she has and look for something new.

**Reviewing what she added.** Dana goes to claude.ai/plugins; clicking "Plugins" in the sidebar would lead to the same place. She opens Your plugins > Show all. To separate the list by type, she uses the quick filters, first showing plugins that contain only skills and then those that contain only connectors. Each card also states its type.

**Looking for something new.** The page offers categories for browsing by topic, department, industry, or everyday life. Since Dana wants something for her job, she browses by department. As she reads the directory, she sees that public plugins show one of two labels, Verified or Community.

**Comparing two candidates.** One item that interests her is a plugin and another is a connector. Both open on the same detail page layout, so she reads them in a matching format.

**Putting a skill to work.** Back in a chat, Dana types "/" to use one of her skills. The "+" button is the other way to do it. Skills work as plugins in this experience, and she can still share a skill when a colleague asks for it.